**Tolerances on Path C1**

Path C1, the STEP-file route of the `rfq-to-quote` skill in Anthropic's Claude for Manufacturing plugin, reads no tolerances from the STEP file. Every feature's `tolerance` is null and its `reading_basis` is `unreadable_flagged`. The gap is recorded on `unreadables` as "no tolerance in the STEP file; ask the customer for the drawing or a tolerance spec." That question returns to the customer through intake. The skill never derives a tolerance from the model's nominal geometry or from what is typical.